**Keeping the "describe it once" promise**

An owner who has already defined a report should not have to define it again. If "Run the Monday report" is answered with questions about which metrics to include and what period to cover, the promise of "describe it once" is broken, and repeating that each month drives the owner to stop using the tool. That warning appears in the gotchas file of report-builder, a skill in Anthropic's Small Business plugin, which instructs Claude to always read `saved_reports.md` first and then run the saved report that the owner named.